# Lab exercise: label the events in a web search stream from the Claude API

This exercise uses the Messages API with streaming enabled. In the Messages API, Claude can search only if the request adds a `web_search` tool to `tools`. Managed Agents works the other way, since web search is on by default there once the agent toolset is added. Below are three `data` payloads from one streamed turn, out of order. Put them in sequence and mark where the stream falls silent.

```json
// A
{"type": "content_block_start", "index": 2, "content_block": {"type": "web_search_tool_result", "tool_use_id": "srvtoolu_xyz789", "content": [{"type": "web_search_result", "title": "Quantum Computing Breakthroughs in 2025", "url": "https://example.com"}]}}

// B
{"type": "content_block_start", "index": 1, "content_block": {"type": "server_tool_use", "id": "srvtoolu_xyz789", "name": "web_search"}}

// C
{"type": "content_block_delta", "index": 1, "delta": {"type": "input_json_delta", "partial_json": "{\"query\":\"latest quantum computing breakthroughs 2025\"}"}}
```

**Solution: B, C, silence, A.**

B opens the search call. A `server_tool_use` block records a call to a tool that Anthropic runs, and this one names `web_search` and assigns the call an `id`. It holds no query yet.

C delivers the query. The `input_json_delta` carries it in `partial_json` as a string of JSON text, which explains the escaped quotation marks. Its `index` of 1 matches the block that B opened.

The silence comes next. Search events travel in the same stream as everything else, and the stream pauses while the search runs, after the query has streamed and before any results arrive.

A ends the wait. Its block type is `web_search_tool_result`, its `tool_use_id` repeats the `id` from B, and its `content` lists `web_search_result` items with fields such as `title` and `url`. Claude's response with citations streams after A.